**Q: Riverside connector for Claude: which tools create and manage edits?**

The connector for Riverside, the video and podcast creation platform, lists several tools for this in the Claude marketplace. Two concern starting an edit: `editing_create_edit_from_recording` and `editing_clone_edit`. Cutting is covered by `editing_cut_time_ranges`, and the list also includes `editing_apply_verified_edit_plan` and `editing_batch`. For revisions of an edit, the connector has `editing_get_revision` and `editing_compare_revisions`. All seven of these tool names start with the `editing_` prefix. They relate to the listing's statement that Claude, once connected to Riverside, can cut clips and make edits for you.